Grace opened a pull request proposing a change to the Model Context Protocol (MCP) specification. One morning she found it closed by the person who runs the working group covering that area, with a comment explaining that it does not match the group's plans. She disagrees and wants to know her options.

The closure is within a working group Lead's duties. A Lead triages Specification Enhancement Proposals (SEPs) in the group's scope and closes those that do not fit the roadmap. When doing so, the Lead must give written rationale on the pull request, which is the comment Grace received. As the SEP's author, Grace may appeal the closure to the Core Maintainers. She should read the rationale on the pull request and, if she still disagrees, take her appeal to them.